An operations director is weighing a purchase for his company's legal department and asks a plain question: if general-purpose chat assistants keep getting smarter, why pay for a tool made only for lawyers?

Anthropic's case study on GC AI, a platform for in-house legal teams whose intelligence layer runs on Claude, offers one answer. It says that as Claude's capabilities advance, GC AI continues to channel those improvements into deeper, more specialized legal workflows, and that a horizontal AI tool, meaning a general one, cannot replicate them. Those workflows combine company-specific playbooks with a department's institutional knowledge, such as approved positions, risk tolerance and preferred language. By the case study's account, a stronger Claude feeds into that legal structure. The director should read this as the case study's claim about GC AI.